Matching the accuracy of human reviewers in spotting document issues is a result that Anthropic's case study reports for a Japanese document review system. Two design features are described alongside it: a database of past reviews supplies few-shot examples (samples included in prompts), and common AI mistakes, like proposing non-substantive changes, are filtered out. The system runs on Claude in Amazon Bedrock and was built by Nomura Research Institute (NRI).